# Linked billing: an introduction

Linked billing is a beta feature from Anthropic for companies that build a product on Claude and want their customers to pay for the Claude usage. Such a company is called the platform. Its customer connects its own Claude Console organization to the platform's app through OAuth, so nobody pastes an API key into a form. The platform stores a connection ID and never holds the customer's key. It runs Claude on the customer's behalf, and Anthropic sends the bill straight to the customer.

**Scope.** Two endpoints are covered: `/v1/messages` and `/v1/chat/completions`. The payer is chosen request by request, and it can be either the customer or the platform. The Message Batches API and Claude Managed Agents are not covered yet. When only certain features are charged to the customer, the platform should name them, and it shouldn't say that all Claude usage goes to the customer's organization unless that is true.

**Eligibility.** The customer needs a Claude Console organization that Anthropic bills directly. Three groups can't link:

- customers who get Claude through a cloud provider such as Bedrock, Vertex AI, or Foundry
- Claude subscription plans (Pro, Max, Ultra, Team, and Enterprise)
- Console organizations that pay through the AWS, Google Cloud, or Azure marketplace

**Where requests run.** Only the charge moves to the customer. The request itself executes in the platform's organization, so the customer's IP allowlists, encryption keys, and data retention settings have no effect on it. Content is handled under the platform organization's agreement with Anthropic. Rate limits, model access, and service tier also belong to the platform's organization, and every linked customer shares them.